**The `items` schema of `anthropic_beta_tunnels`**

`items` is the read-only list returned by the `anthropic_beta_tunnels` data source of the Anthropic Terraform provider (public beta). Each entry describes one tunnel through five attributes, all read-only and all of type String: `id`, `display_name`, `domain`, `created_at` and `archived_at`. They give the tunnel's unique identifier, its human-readable name, its Anthropic-assigned hostname, its creation time and its archive time.

```hcl
data "anthropic_beta_tunnels" "all" {}

output "tunnel_ids" {
  value = [for t in data.anthropic_beta_tunnels.all.items : t.id]
}
```